**Does Claude have a shared spreadsheet or a brainstorming board? Which plans?**

It has both. Claude Sheets is a spreadsheet with formulas, and you, your team and Claude edit it together. Claude Whiteboards is a shared board on which you, your teammates and Claude map out ideas. Each of them is in beta and is offered on paid plans. Both are artifacts, the work products that Claude makes in a conversation and opens beside the chat, so you can edit a sheet or board directly or ask Claude to change it. For organizations on an Enterprise plan, an Owner selects which artifact kinds are turned on.